Priya is building a delivery-planning assistant in Python. Claude asks for a weather lookup, her code runs it, and she is unsure what the second request should contain. She has considered sending only the lookup result.

With extended thinking and tool use on Claude Sonnet 5.5 in the Claude API, the follow-up `messages` array has three parts. First comes the original user message, unchanged. Next is the assistant turn, holding every block of the first response in order and unmodified. Last is a user turn carrying the tool result. In the Python SDK:

```python
messages = [
    {"role": "user", "content": question},
    {"role": "assistant", "content": response.content},
    tool_result_turn,
]
```

Here `question` is the original prompt, `response` is the first reply, and `tool_result_turn` is the user turn with the `tool_result` block. The Claude Cookbook's Claude Sonnet 5.5 example sent this full replay and succeeded with `stop_reason=end_turn`.